**Zoom plugin, Electron Meeting SDK: which modules count as optional?**

Six modules carry the "Advanced/optional" label in the Electron Meeting SDK module map, the file that groups the Zoom Electron SDK module references in the partner-built Zoom plugin for Claude (GitHub repository anthropics/knowledge-work-plugins). They are `zoom_rawdata`, `zoom_meeting_webinar`, `zoom_meeting_ai_companion`, `zoom_meeting_whiteboard`, `zoom_meeting_polling` and `zoom_meeting_qa`.

The map gives them as these files:

- `module-zoom_rawdata.md`
- `module-zoom_meeting_webinar.md`
- `module-zoom_meeting_ai_companion.md`
- `module-zoom_meeting_whiteboard.md`
- `module-zoom_meeting_polling.md`
- `module-zoom_meeting_qa.md`

Advanced/optional is the last of the map's four groups, following Bootstrap and auth, Core meeting controls, and Settings.